Eight tools in the Claude marketplace listing for the Webull plugin are event tools. Their names refer to bars, categories, depth, events, instruments, series, snapshot and tick. A user gets them as part of the plugin that links a Webull account to Claude. The exact identifiers are `get_event_bars`, `get_event_categories`, `get_event_depth`, `get_event_events`, `get_event_instruments`, `get_event_series`, `get_event_snapshot` and `get_event_tick`.